**The Files API and `client.files.upload`**

The Files API stores a file for use in Claude API requests and returns a file ID, a short string that names the stored file. In Python, `client.files.upload` performs the upload, where `client` is the API client. Its `file` argument is a tuple of the file name, the file opened with `"rb"` and the format. After the call below, the ID is in `uploaded.id`.

```python
with open("vision-example.jpg", "rb") as f:
    uploaded = client.files.upload(
        file=("vision-example.jpg", f, "image/jpeg"),
    )
```